# Decision Guide: Which Error Channel for a Failed MCP Tool Call?

A Model Context Protocol (MCP) server on specification version 2026-07-28 has two ways to report that a `tools/call` request went wrong. It can return a `CallToolResult`, the normal result object, with the boolean `isError` set to true. Or it can return an MCP error response at the protocol level. The choice depends on where the failure arose.

| Situation | Channel |
|---|---|
| The error originates from the tool | `CallToolResult` with `isError: true` |
| Tool input is invalid | `CallToolResult` with `isError: true` |
| A required argument is missing | `CallToolResult` with `isError: true` |
| Finding the tool failed | MCP error response |
| The server does not support tool calls | MCP error response |
| Any other exceptional condition | MCP error response |

**Did the error come from the tool?** Then it SHOULD travel inside the result. The reason is visibility: if it went out as a protocol-level error, the LLM would be unable to see that something failed and could not self-correct.

**Was the input bad?** The specification's examples put these cases in the result too, with a text block explaining the problem. A rejected date looks like this:

```json
{
  "resultType": "complete",
  "content": [
    {
      "type": "text",
      "text": "Invalid departure date: must be in the future. Current date is 08/08/2025."
    }
  ],
  "isError": true
}
```

The example for a missing argument has the same shape, with the text `Invalid arguments for tool calculate: Missing required property 'expression'`. In both, `resultType` stays `"complete"`, and `isError` is what marks the failure.

**Is the flag set?** `isError` is optional, and an unset value is assumed to be false. A result that describes a failure in its text but omits the flag therefore counts as a successful call.